A revenue operations engineer is reviewing the files behind his team's weekly call briefings. A rep has asked him what happens when a customer cancels a meeting, and he wants to find where such cases are addressed.

The Common Room plugin's weekly-prep-brief skill points to a reference file, `references/briefing-guide.md`. The skill describes it as holding guidelines for structuring briefings, prioritization logic, and how to handle edge cases. The edge cases named as examples are cancelled meetings and new accounts with no data.

The skill's main file, `partner-built/common-room/skills/weekly-prep-brief/SKILL.md` in the anthropics/knowledge-work-plugins repository, sets out the four-step process and the output template. For the rep's question about cancellations, the engineer should open `references/briefing-guide.md`, since that is the file listed for those cases.